Dateless model IDs of the Claude 4.6 generation and later are snapshots in their own right. An ID like `claude-opus-4-7` is the canonical ID for its release and maps to one fixed model snapshot. It resembles the older Claude API aliases, such as `claude-haiku-4-5`, but it is not an alias. Nor is it an evergreen pointer, meaning a name that routes to the latest or best-performing version.